**Q: I'm a backend developer. People at work rave about Cowork, but is that the mode I want for working on our repo?**

For software work, reach for Code mode, which is Claude Code in the Claude desktop app. It is a full development environment that runs inside your codebase and has terminal and git access, and it is built for developers who write and ship software. Cowork is the desktop app's mode for delegating work that spans many tools and ends in a finished output, while Chat covers turn-by-turn dialogue. When the job is building software in your repository, Code is the match.